The product lead at a small scheduling startup wants the company's MCP server listed in a directory where users can find it. Her engineer proposes shipping it as a downloadable bundle with the runtime included, and she wants to know whether that is the route Anthropic favors.

It is not the primary one. The `build-mcpb` skill in Anthropic's mcp-server-dev plugin states that MCPB, the format that packages a local MCP server with its runtime into one installable file, is the **secondary** distribution path. For directory listing, the skill says Anthropic recommends remote MCP servers, and it points to https://claude.com/docs/connectors/building/what-to-build. The skill reserves MCPB for servers that must run on the user's machine. If the startup's server only calls cloud APIs, the skill says a remote HTTP server is almost certainly what the team wants.